**Fetching the offline Claude Desktop package for Arm or x64 Linux devices**

To equip Ubuntu devices that can't reach `downloads.claude.ai`, fetch the installer on a computer that is online. That computer needs `curl`, `dpkg-deb` and `gpg` 2.4.1 or later, and Ubuntu 24.04 is one example. Work in an empty folder, one per architecture. These commands target Arm, and `arch=x64` targets x64 devices:

```bash
arch=arm64
url=$(curl -fsS -o /dev/null -w '%{redirect_url}' "https://api.anthropic.com/api/desktop/linux/$arch/offline/latest/redirect")
curl -fo claude-desktop-offline.deb "$url"
curl -fo claude-desktop-offline.deb.asc "$url.asc"
```

The folder then holds the offline `.deb` of Claude Desktop on third-party (3P) and its `.asc` signature file.